**Claude-issued assertions come first in testing**

Claude-issued identity assertions are the kind a connector builder should test first when implementing Enterprise Managed Auth. An identity assertion is the signed JWT that Claude presents to the connector's authorization server, and the Claude-issued kind comes from an issuer URL on the host `identity.anthropic.com`. The test organization, on a Claude Team or Enterprise plan, needs no SSO, no verified domain, and no identity provider.